A print shop's order system should mark a job "proof ready" when its agent stops working. The developer got this right in a script that reads a live session, then copied the same string comparison into a webhook handler. The handler's condition never matches.

In Claude Managed Agents (beta, header `managed-agents-2026-04-01`), the session event stream names its event types `{domain}.{action}`. In `agent.message` the domain is `agent` and the action is `message`, and `session.status_idle` follows the same pattern. Webhook event types are a separate set, and some of their names differ from the stream's.

| Where the event arrives | Idle event type |
| --- | --- |
| Session event stream | `session.status_idle` |
| Webhook | `session.status_idled` |

The print shop's webhook handler has to compare against `session.status_idled`, with the final "d". The streaming script keeps `session.status_idle`.